**My manager wants to know why our Claude API feature takes so long, and she wants the answer without a big API bill. What order should I investigate in?**

Go from cheapest to most expensive. Start with the timing logs your application already writes, since reading them is unbilled. Next, read the code that builds requests and runs the agent loop, which is unbilled too. The third source of evidence is a timed baseline run, where you send real requests through the current setup and measure them. That one is billed because it spends real API money, so estimate its cost and get your manager's approval before running it. The first two steps can begin today without touching the budget.